Midway through the term, students at a consumer clinic report that their first drafts keep coming out with the wrong caption format. The supervisor wants to know where to look. According to the cold-start-interview skill in Anthropic's claude-for-legal legal-clinic plugin, when `/draft` uses the wrong caption or `/ramp` onboarding misses something, the fix is usually in the clinic's configuration file, `~/.claude/plugins/config/claude-for-legal/legal-clinic/CLAUDE.md`. The skill also lists what clinics most commonly change later. Practice areas change when the clinic takes on a new one. Supervision style, whether formal review queue, configurable flags or lighter-touch, is often revised, since many clinics start one way and shift after the first semester. Jurisdiction and local rules change when a matter lands in an unusual court.